**Q: Are the Connectors in Claude really just MCP servers under a different name?**

Yes. In Claude, the MCP Servers that users can instantly connect to are known as Connectors. An MCP Server is the part of the Model Context Protocol (MCP) through which an application makes its tools and data available to an AI assistant. Anthropic describes Connectors as a straightforward way to connect Claude to your work apps. They are pre-built, so adding one means opening Claude, browsing the available connectors and clicking. As of Anthropic's October 31, 2025 article on MCP, they included Notion, Linear, Stripe, Canva, Figma, Hubspot and Sentry.